# How to rotate a bearer secret on a Claude Tag Bundle with Python

A Claude Tag Bundle can hold credentials that let Claude call outside services from Slack. The Claude Tag API, which is in beta and available only to Claude Enterprise organizations, lets your own systems replace the secrets in those credentials. These steps rotate a `bearer` credential, the type used for an API key or token sent in an HTTP header.

**1. Read the credential first.** Look at its hosts and settings, including any token endpoint. The new secret will be used under those values, and another person might have edited them since you last looked.

**2. Send the update.** Include every header that the credential needs, and write each header's whole value, including a scheme such as `Bearer`.

```python
import os
import anthropic

client = anthropic.Anthropic()

current = client.beta.organization.claude_tag.bundles.credentials.retrieve(
    "apc_01SvpyRQK3nN6eH9uhRA7n1q",
    bundle_id="capp_011CZkZjLP1cWxj5EtMmdgbq",
)
print(current)  # review hosts and settings before continuing

secret = os.environ["NEW_BILLING_API_KEY"]

credential = client.beta.organization.claude_tag.bundles.credentials.update(
    "apc_01SvpyRQK3nN6eH9uhRA7n1q",
    bundle_id="capp_011CZkZjLP1cWxj5EtMmdgbq",
    auth={
        "type": "bearer",
        "headers": [{"name": "Authorization", "value": f"Bearer {secret}"}],
    },
)

print(credential.id)
```

The printed ID matches the one you sent, because an update through the API preserves it. Replacing a secret by hand in claude.ai works differently: the credential receives a new ID, the old one returns `404`, and you find the replacement by listing the Bundle's credentials.

**3. Pause before revoking.** Claude Tag switches to the new secret within about a minute, and that includes work already underway. Leave the old secret valid at the service for a few minutes, then revoke it.